# Five pairs of Claude Platform terms that are easy to mix up

**Browser use tool and computer use tool.** The browser use tool works on webpages: Claude navigates, reads and interacts with them in your own browser environment. The computer use tool works on a desktop environment, where Claude has screenshot, mouse and keyboard control.

**Client-side fallback and server-side fallback.** Both deal with a request that a safety classifier declined, and both retry it on another model. Client-side fallback is a middleware in the Anthropic SDKs, and it tries the fallback models you list. With server-side fallback, the Claude API performs the retry inside the same call and sends back one response.

**Inference geo and workspace geo.** These are the two controls of data residency. Inference geo concerns where model inference runs. Workspace geo concerns where data is stored at rest.

**API tracing and SDK tracing.** Each produces OpenTelemetry spans, and together they cover Messages API requests, tool uses and Managed Agents sessions. In API tracing, the Claude API sends spans to your observability platform for each model request and tool use that it runs. In SDK tracing, the Anthropic SDK emits spans inside your application for each request it sends and each tool that its tool runner runs.

**Mid-conversation system message and turn-scoped system message.** The first is a system instruction added partway through a conversation, leaving the top-level system prompt and the cached prefix before it unchanged. The second is a short-lived variant that applies only until the next user message. After that point it remains in the history, renders nothing and costs no input tokens.